**Q: What does swapping the model and permission mode between two turns look like in the Python Claude Agent SDK, and how do I confirm it worked?**

Open a `ClaudeSDKClient`, finish the first turn, call the setters, then send the next query. `AssistantMessage.model` shows which model answered.

```python
import asyncio
from claude_agent_sdk import AssistantMessage, ClaudeAgentOptions, ClaudeSDKClient

async def main():
    options = ClaudeAgentOptions(model="claude-sonnet-5")
    async with ClaudeSDKClient(options=options) as client:
        await client.query("Reply with exactly: ready")
        async for message in client.receive_response():
            if isinstance(message, AssistantMessage):
                print(message.model)

        await client.set_model("claude-opus-5")
        await client.set_permission_mode("acceptEdits")

        await client.query("Reply with exactly: done")
        async for message in client.receive_response():
            if isinstance(message, AssistantMessage):
                print(message.model)

asyncio.run(main())
```

On the Claude API, the first turn reports `claude-sonnet-5` and the second `claude-opus-5`. Each model has its own prompt cache, so the request after the switch recomputes the full conversation uncached.